To attach hooks to four different events from a single file, a Claude Code plugin can use the event names as top-level keys and give each one an array of entries that pair a `matcher` with a `hooks` array. The events `PreToolUse`, `PostToolUse`, `Stop` and `SessionStart` are laid out this way in the `hooks/hooks.json` of `enterprise-devops`, an invented plugin shown as the advanced example in the plugin-structure skill of plugin-dev, in Anthropic's claude-plugins-official repository. Its `PostToolUse` key holds one entry:

```json
"PostToolUse": [
  {
    "matcher": "Bash",
    "hooks": [
      {
        "type": "command",
        "command": "bash ${CLAUDE_PLUGIN_ROOT}/hooks/scripts/workflow/update-status.sh",
        "timeout": 15
      }
    ]
  }
]
```